**In my old loop I stuffed background material into the messages array. With Claude Managed Agents holding the history, how do I get our style guide and reference docs to the agent?**

You still control context after migrating from the Messages API. Claude Managed Agents (beta) gives you three ways to inject it:

- **The system prompt**, which is set on the agent definition.
- **File resources**, meaning files that you upload or mount as session resources.
- **Skills.**

For your case, the style guide could go in the system prompt on the agent, while the reference docs could be supplied as files on the session. The session stores conversation history server-side, so you no longer maintain a messages array and pass it back on each turn.